**Questions about what the portfolio-rebalance-review skill reports**

These answers cover the portfolio-rebalance-review skill in Anthropic's Claude for Financial Advisors plugin.

**Does the review say whether an allocation is good or bad?**
No. The skill takes no suitability position. Claude is instructed to frame every drift, risk and concentration figure only as within or outside its governing reference, the standard it is measured against, such as an IPS (investment policy statement) band. The rule extends to prose: the Executive Summary, notes and chat reply describe and never characterize. The Executive Summary must still identify what matters most.

**Why does the same reference wording repeat throughout the output?**
The drift analysis's Data Note supplies the label, and that exact string is reused in the Step 2 tables, the Step 5 memo and the Step 6 Executive Summary. The purpose is to stop a figure and its reference from diverging between sections.

**Will an old IPS stop the rebalance?**
It will not. The IPS's "last reviewed" date is checked against the firm's stated cadence, and any staleness is noted beside the drift table. Lacking a cadence on file, the skill flags an IPS not reviewed in the last 12 months, describing that as a common industry norm for fiduciary accounts, and asks for the firm's real policy.

**Where do volatility and stress-test figures come from?**
They come from Step 2b, Portfolio Analytics, which uses a platform such as BlackRock Advisor Center to show the risk a household's allocation carries and its behavior under stress. The results supplement the portfolio platform's Step 1 figures and do not replace them.

**What if that platform isn't connected?**
Step 2b is left out, and nothing is marked "pending" for it. Claude may not derive volatility, stress, scenario or risk-driver numbers from assumed sensitivities, rules of thumb or the holdings. Quoting another connected system's own figure is allowed, with attribution and its reference.